Removing an attached file from a Managed Agents session requires naming both the resource and the session that holds it, and the two IDs are passed differently. The positional slot is for the resource's ID, while the session is identified by name with `sessionID:`. PHP developers using the Claude SDK make this call through the beta method `delete` on `$client->beta->sessions->resources`.

```php
$client->beta->sessions->resources->delete(
    $resource->id,
    sessionID: $session->id,
);
```